A loop that confirms only agent tool calls leaves paused MCP tool calls unanswered, and the Claude Managed Agents session keeps waiting on them. Java clients therefore test for the `ASK` evaluated permission in two places and send a `BetaManagedAgentsUserToolConfirmationEventParams` for each call that matches. In the Anthropic Java SDK's beta API, the agent tool case is `isAgentToolUse()` with `asAgentToolUse()`, which also exposes the tool's `name()`. The MCP case is `isAgentMcpToolUse()` with `asAgentMcpToolUse()`.

```java
var ask = Optional.of(BetaManagedAgentsAgentEvaluatedPermission.ASK);
boolean paused =
    (event.isAgentToolUse() && event.asAgentToolUse().evaluatedPermission().equals(ask))
    || (event.isAgentMcpToolUse() && event.asAgentMcpToolUse().evaluatedPermission().equals(ask));
```